A listener who wants to know where their audio is playing, or who wants to move it to a different device and keep listening, can do so from Claude. Both checking the current playback location and switching devices are named abilities of one marketplace plugin. That plugin, listed on claude.com, is Spotify.